Procurement at a car-rental firm wants the fleet-planning assistant moved from the Claude API to Claude Platform on AWS. The assistant runs partly on Claude Opus 5.6 and partly on Claude Mythos 5.2, and both parts condense long sessions whenever the app asks.

That condensing is on-demand compaction, a Messages API beta (header `compact-2026-09-04`) in which the `compaction` parameter returns a summary block. Claude Platform on AWS offers it in beta for Claude Haiku 5.5; Claude Sonnet 4.6, 5, 5.5 and 5.6; Claude Opus 4.6, 4.7, 4.8, 5, 5.5 and 5.6; and Claude Fable 5, 5.1 and 5.2.

This matches the Claude API's list except that no Claude Mythos model appears. The Claude Opus 5.6 part keeps the feature after the move. The Claude Mythos 5.2 part needs one of the listed models to compact on that platform.